The only moment to decide whether a Claude Managed Agents session's agent blocks on tool results is the moment you create the session. Afterward the choice is locked in both directions, from blocking to non-blocking and back, because updates do not touch it. Getting the other behavior therefore means creating a different session. The create-only field behind this rule is `async_tools`, passed here with the Python SDK:

```python
session = client.beta.sessions.create(
    agent=AGENT_ID,
    environment_id=ENVIRONMENT_ID,
    async_tools={"type": "enabled"},
)
```